# Hardware button and rotation shortcuts in the iOS Simulator pane

The iOS Simulator pane in Claude Code Desktop (public beta, macOS) presses hardware buttons on a simulated iPhone or iPad with the same shortcuts as Apple's Simulator app:

- **Cmd+Shift+H**: Home
- **Cmd+L**: lock
- **Cmd+Up Arrow** and **Cmd+Down Arrow**: volume

Rotation has its own control. The pane's rotate button, or **Cmd+Right Arrow**, turns the iPhone or iPad a quarter turn clockwise.